Schema validation rejects every record in a data pipeline at a commercial bakery. The developer declared the Claude budget columns as numbers in dollars, but the values arrive in quotation marks and look a hundred times too large.

The schema needs to change. The Spend Limits API, used by Claude Enterprise organizations, sends all monetary values as strings in minor units of the organization's billing currency, which means cents for USD. The string `"50000"` represents $500.00. To display dollars, parse the string as a decimal and divide by 100, and avoid binary floating-point for large values. In Python, the standard library handles it:

```python
from decimal import Decimal

dollars = Decimal("50000") / 100
```

The same format applies to `period_to_date_spend`, which might include a fractional part such as `"41280.125"`. The `amount` field is also nullable, so the pipeline should check for `null` before parsing.